`thinking: { type: "enabled", budget_tokens: N }` enables extended thinking on older Claude models, those that predate adaptive thinking (which is used from Opus 4.6 and Sonnet 4.6 on). The Claude API places two limits on N: its minimum is 1024, and it must be less than `max_tokens`. These Ruby SDK arguments to `client.messages.create` meet both:

```ruby
max_tokens: 16000,
thinking: { type: "enabled", budget_tokens: 1024 }
```